Signing requests with SigV4 under AWS IAM is the authentication method that both AWS routes to Claude have in common. The API key option is where they part. Requests to Amazon Bedrock (`bedrock-mantle` or `bedrock-runtime`) can use an Amazon Bedrock API key. The Anthropic-operated offering names its own key type, the Claude Platform on AWS API key.